**We're on Azure's managed database with its built-in pooler in transaction mode. Does that count as PgBouncer for the self-hosted Claude Managed Agents 0.20.0 upgrade, and can we deal with it afterward?**

It counts, and it can't wait. Azure's built-in PgBouncer in transaction mode is treated like any other PgBouncer in that mode. You need to change how your servers connect to the database before you upgrade. If you skip this, sessions can end permanently.

There's a related task if you wrote any database connection strings yourself. Some forms of connection string prevent the server from starting, so review yours for those forms as you prepare the new release's settings.